bolt.new began its Claude Opus 4.6 early access period, the days of testing before public launch, by setting up a dedicated Slack channel. Its testers deliberately avoided sharing impressions early so that they wouldn't bias each other. According to Anthropic's February 9, 2026 article, the company combined hands-on stress testing with its automated eval platform, which tests build quality, bug fixing, codebase understanding and design aesthetics.